Per-tool filtering of URL origins is possible for two of the three sources that Claude Platform's web fetch tool accepts. Client-side tool results and server tool results can each be fully on (`"all"`), fully off (`"none"`), or filtered by tool name with `"only"` or `"except"`; on the server side the names are `web_search` or `web_fetch`. User messages have no filter, just on or off. The matching `url_sources` keys are `client_tool_results`, `server_tool_results` and `user_input`.

```json
"url_sources": { "user_input": { "type": "none" } }
```